**One row per project, or only certain projects**

*New to the Usage and Cost Analytics API. How do I get a breakdown for every project, and then narrow it to just the ones I care about?*

Those are two separate parameters, both part of the project reporting beta (header `analytics-usage-cost-2026-08-24`). Grouping gives one row for each project:

```
group_by[]=claude_project_id
```

Filtering returns only the projects that you name:

```
claude_project_ids[]=claude_proj_...
```

You can get the IDs from a report: take the `claude_project_id` value from a row and put it in the filter. Watch out for upgraded projects, which have more than one ID. For an upgraded project, add a `claude_project_ids[]` entry for each of its IDs. Both forms work on the usage endpoint and the cost endpoint.